**Q: I want to add one extra instruction on top of Claude Code's default system prompt in the base action. That's `--system-prompt`, right?**

Not quite. In the Claude Code Base Action (`anthropics/claude-code-base-action`), `--system-prompt "..."` sets a custom system prompt, while `--append-system-prompt "..."` is the flag that appends text to the default system prompt. Both go in the `claude_args` input, which passes flags to the Claude CLI. For your case, append:

```yaml
claude_args: |
  --append-system-prompt "After writing code, be sure to code review yourself."
  --allowedTools "Bash(git:*),Read,Glob,Grep"
```

To supply a custom system prompt, write it like this:

```yaml
claude_args: |
  --system-prompt "You are a senior backend engineer. Focus on security, performance, and maintainability."
  --allowedTools "Bash(git:*),Read,Glob,Grep"
```